# Design note: running Claude Agent SDK sessions on serverless hosts

**Problem.** Our workers are stateless containers, and the host that continues a task may not be the one that began it.

**Transcript storage.** We pass a `session_store` / `sessionStore` adapter to the SDK. It mirrors transcripts to our own backend so that a different host can resume them. The Claude Code subprocess writes to local disk first even with the adapter in place, so each worker still performs local writes.

**Session IDs.** Each SDK interaction creates or continues a session, and resuming needs its ID. `ResultMessage.session_id` exists in both SDKs and on every result subtype, along with `total_cost_usd`, `usage` and `num_turns`, so a run that ends in an error can still be costed and resumed. A session crash is the gap: it may produce no result message. For that reason we also record the ID at init, where the `SystemMessage` offers it as a direct field in TypeScript and inside `SystemMessage.data` in Python. Python code built on `ClaudeSDKClient` has IDs handled automatically across multiple calls.

**Cost records.** A crash can alternatively end in an `error_during_execution` result with a `null` `stop_reason` and cost fields that may be zeroed, so we flag those rows as unreliable. Python workers check `total_cost_usd`, `usage` and `model_usage` for `None`, as all three are optional.

**Compaction.** Compaction summarizes older messages. A `PreCompact` hook runs beforehand and archives the full transcript, tagged with the hook's `trigger` value, `manual` or `auto`. To compact at a point of our choosing, a worker sends `/compact` as a prompt string, like any other SDK input.